**Q: I assumed the chart rules in the graphing skill of the claude-tag-data-viz plugin are fixed requirements that every chart has to satisfy. Is that how they work?**

No, they are starting points. The graphing skill, part of the claude-tag-data-viz plugin in the GitHub repository anthropics/claude-tag-plugins, lists them under the heading "Judgement, not flags" and introduces them this way: "These are the defaults of good charts. Deviate when the data argues for it." The list covers label rotation, bar width, value labels, bar order, titles, legends and annotations. Claude writes the plotting code itself, and the skill's `chartkit` library supplies only the parts meant to stay consistent across charts: typography, colors derived from the background, the title and caption frame, and offline HTML packaging.